A consultancy labels its Claude projects by client. Whenever a contract is signed, Anders wants his Rust onboarding job to add the new client's name under that label, after checking that it is not there already.

The label is a project tag key, and the client names are its values. In the Anthropic Rust SDK, the values have their own beta resource:

```rust
client.beta().organization().apps().project_tag_keys().values()
```

Both of its methods use `/v1/organizations/apps/project_tag_keys/{project_tag_key_id}/values`. For the check, `list(ValueListParams)` sends `GET` and returns `Page<BetaProjectTagValue>`. For the addition, `create(ValueCreateParams)` sends `POST` and returns the `BetaProjectTagValue`.

Anders should verify the spelling before he calls `create`. The `values()` resource has no update method and no delete method, so it gives him no call for correcting or removing a value.